For Finance and Accounting work such as Financial Statement Review, Finance Controls Review or Executive Financial Reporting, the NetSuite SuiteSkills plugin in the Claude marketplace has a dedicated skill. The same skill also covers Cash and Liquidity, Match Vendor Credits to Bills and Expense Close Assistant, among other items. In the plugin's listing, it appears as `netsuite-suiteskills-finance`.